An empty store is a valid starting point for persistent memory in Claude Managed Agents, but you may prefer that the agent begin with house rules already written down, such as a date format. Up to 100 kB (around 25k tokens) fits in each pre-loaded text document. With `store` being a memory store (beta) created earlier, the Python request supplies its ID, a path and the text:

```python
client.beta.memory_stores.memories.create(
    store.id,
    path="/formatting_standards.md",
    content="All reports use GAAP formatting. Dates are ISO-8601...",
)
```

This optional pre-loading is called seeding, done with `client.beta.memory_stores.memories.create`.